`openssl x509 -noout -fingerprint -sha256` computes the SHA-256 fingerprint in all three certificate authority (CA) fingerprint commands for a Claude Enterprise MCP tunnel on release 3.0.0 or later: Helm, Docker Compose, and your own server certificate. Each command then cleans up the output the same way. `cut -d= -f2` drops the label, `tr -d :` deletes the colons, and `tr A-F a-f` lowercases the letters, which leaves 64 hexadecimal characters. The Docker Compose form shows the whole chain:

```bash
sudo cat data/ca.crt | openssl x509 -noout -fingerprint -sha256 | cut -d= -f2 | tr -d : | tr A-F a-f
```